A furniture configurator company wants proof that each Anthropic access event it reads is the one Anthropic logged. Its script merely confirms that the event has a position number.

The Access Transparency transparency log (beta) answers this with inclusion proofs, checked for every new event the Activity Feed serves. Rebuild each candidate leaf: the version byte plus canonical JSON, under each leaf version whose fields include every optional field the event has as a string (every version when it has none). Hash each candidate, here in Python:

```python
import hashlib

def leaf_hash(entry):
    return hashlib.sha256(b"\x00" + entry).digest()
```

Fetch the inclusion proof and walk its audit path from each hash, at the event's index, up to the root hash of the verified checkpoint, the log's signed statement. One candidate reproducing the root verifies the event. If none does, the served event is not the event the log committed.